**A Claude API response that ends before the answer**

A request can finish with no answer text at all when the model's reasoning and tool calls use up the turn's output allowance first. With thinking on, those tokens count toward the same ceiling as the visible reply. The response reports `stop_reason: "max_tokens"`, which your code should catch like an error. The fix is to raise `max_tokens` above what genuine answers need.